A weather-alert service for farmers paused its Access Transparency enrollment over the winter and rejoined in spring. Reviewing the year's Activity Feed, an engineer finds events with no log position and needs a rule for which gaps are normal.

With the transparency log (beta), an `anthropic_access` or `cmek_preserve` event is served without `transparency_log_leaf_index` in just two cases:

1. The organization is not enrolled, meaning before enrollment or between an un-enrollment and a re-enrollment.
2. The event was recorded before the organization's log was created. For organizations enrolled before the transparency log was introduced, this includes their earlier history.

His rule compares each index-less event's date against the log's creation and the enrolled periods. The winter gap fits the first case. An event lacking the index, dated after log creation and inside an enrolled period, is not expected.